`budget_tokens` belongs to extended thinking, the manual thinking mode found on earlier Claude models. Four newer models list adaptive thinking, where the model decides how much to think and effort steers it:

- Claude Fable 5.2: adaptive, always on
- Claude Opus 5.6: adaptive, always on
- Claude Sonnet 5.6: adaptive, always on
- Claude Haiku 5.5: adaptive, without the "always on" label